With a demo an hour away, a mobile developer types `/fast` in Claude Code to turn on fast mode. The command declines, and the message includes the words "is not in your organization's allowed models".

The refusal comes from `availableModels`, the allowlist that administrators set in managed or policy settings to restrict which models users can select. Turning on fast mode can switch the session to a different model, so Claude Code checks the model that the session would run on afterward. When that model is outside the allowlist, `/fast` refuses to enable fast mode. What counts is the model the session would end up on, so the developer can be refused even though his current model is allowed. An administrator would need to add that model to `availableModels`.